A trivia host named Kwame wants his online quiz night to feel like a television set: contestants in chosen spots, a themed backdrop, and a scoreboard floating on screen. He wonders how much of the meeting window an app can actually control.

With immersive mode in the Zoom Apps SDK Layers API, the answer is the entire meeting video area. The app decides where each participant's video appears, adds background images, and overlays web content. In the SDK those three jobs map to `drawParticipant`, `drawImage` and `drawWebView`.

The Zoom plugin in Anthropic's `knowledge-work-plugins` repository has a guide to this mode, and it lists game shows among the use cases, along with podcast layouts, talk shows, classrooms and branded meetings. Kwame's contestants would be drawn participants, his backdrop an image, and his scoreboard a piece of web content layered over them.